When a customer asked Anthropic for help with agent platform infrastructure, the agreed first step was choosing a few real agent use cases. Those cases would then be used to decide what platform work to do and to validate it. Anthropic cites the engagement in support of its advice to put value ahead of a holistic system built to cover every use case, in the article "Don't let infrastructure slow down your agent build."